Sometimes only one classifier's answer needs refreshing on a pull request, such as Code Review (`claude/code_review`) or a custom classifier like `repo/change_risk`. Claude Approvals supports this when the pull request isn't a draft, observe mode is off, and the policy uses that classifier. A fork's latest commit has to be vouched for first by someone with write access. Runs are billed. Comment the classifier's name after the rerun command, with nothing else on the first line, in the form `@claude approvals rerun <classifier>`.